A skill, meaning written policy instructions that Claude loads for a relevant task, is "a control, though an advisory one," according to Anthropic's AI-native SDLC playbook. It makes Claude likely to apply the policy while the code is written, but nothing forces a session to comply. For a policy that must always hold, the playbook calls for something deterministic behind the skill, such as a hook that blocks the action or a review pass that re-checks the policy at the PR. In its words, "The skill makes violations rare and the hook makes them close to impossible."